**Q: The Audible connector for Claude has separate tools for recommending and for previewing, right?**

No, the Audible connector's listing in the Claude marketplace shows just one entry under Tools, and it is named Recommend. The assumption is understandable, because the listing describes the connector as a way to get both audiobook recommendations and previews from Audible. Even so, no second tool for previews appears in the list. Recommend is the only tool named for the connector, which accepts requests for audiobooks by genre, mood, topic or anything else a user thinks of.